**`'maxRetries'` and timed-out attempts: the arithmetic (PHP)**

`'maxRetries'` defaults to 2 in the Claude API PHP SDK, and attempts that time out are retried. Wall-clock time for one call can therefore reach the timeout × (`maxRetries` + 1), plus backoff. With the default, that is three times the timeout. Once the attempts are spent, the call throws `Anthropic\Core\Exceptions\APIConnectionException`.

```php
use Anthropic\Client;
use GuzzleHttp\Client as GuzzleClient;

$client = new Client(requestOptions: [
    'transporter' => new GuzzleClient(['timeout' => 5.0]),
    'maxRetries' => 2,  // up to 5 s × 3, plus backoff
]);
```